**Which URL scheme does a telemetry collector need?**

`https://` is required. An organization that wants Claude Desktop's telemetry export delivered to its own collector, with no copy of that export stored at Anthropic, needs an endpoint address that begins with that scheme. The requirement applies to deployments managed through the Enterprise Admin Console, where administrators enter the address as the OpenTelemetry collector on the **Telemetry & updates** page.